**Q: I deleted a row from Claude Code's agent view yesterday and now I need that conversation again. Is it gone for good?**

No, you can bring it back. Agent view, the `claude agents` screen for background sessions (in research preview), has a past-session picker. Type `/resume` with nothing after it in the dispatch input at the bottom; `/continue` is an alias that does the same thing.

The picker shows past sessions of the repository you opened agent view from, newest first, and it includes sessions you deleted from the list. Any session that already has a row is left out. Select yours and press `Enter`. It resumes as a background session and rejoins the list as a row.